Designers are not the only contributors that a font license can recognize. Engineers, programmers, technical writers and any other person who contributed to the licensed font files (the Font Software) fall under the same term as designers in the SIL Open Font License Version 1.1. That term is "Author". Anthropic reproduces this license for the third-party fonts named in the notices file of its anthropics/skills repository.